**An empty activity feed and what to do about it**

A log-analysis agent on Claude Opus 5.5 calls tool after tool, yet its activity feed gains few new lines because the model seldom writes a note before a call. Its developer has a choice of two fixes on the Claude API. One is an instruction in the system prompt asking for such notes. The other reacts to observed silence with a reminder, as laid out in the example "Reminding a quiet agent to send progress updates". Both aim to raise the number of progress updates, the beta feature behind those feed lines.